Elena's startup sells a browser-based interpreting tool. It enters most customers' calls normally, but one large customer's meetings always turn it away, and her own code and credentials haven't changed. She wants to know who can fix it.

The join fails with code `6603` from the Zoom Meeting SDK for Web. In the error reference of the Zoom plugin, which lives in Anthropic's knowledge-work-plugins repository, this code sits among the system errors (6000 and above) under the name BLOCKED_BY_HOST_ADMIN. It means that the SDK Key, the credential her app uses with the SDK, has been blocked by the host's admin.

The listed solution is to contact the host's admin to whitelist the key. Elena therefore writes to the administrator at the customer that hosts those meetings and asks for her SDK Key to be whitelisted.